With a small budget for teaching colleagues to use AI coding tools, a developer experience lead must decide between company-wide classes and something closer to each team's daily work.

Anthropic's Claude Code case study describes what Stripe tried. Stripe's developer infrastructure team reinforced its message, that an assistant needs context, through engineering all-hands presentations, dedicated training sessions and "hint buttons" placed strategically throughout internal tools. Local examples proved more effective than centralized training. Teams that discovered effective prompts for their specific codebases shared those patterns within their groups, which created organic knowledge transfer. Stripe therefore used both kinds of channel, with the central ones carrying the general lesson and team-level sharing carrying prompts that had worked on the code those engineers maintained.